Hours versus days is the gap in implementation time between the two basic custom UI options for Zoom meetings on Windows. The option measured in days carries high rendering effort, high code complexity and higher CPU use unless the GPU does the work; it is the self-rendered approach. The one measured in hours needs minimal effort with low CPU use and complexity; it is the SDK-rendered approach. Between them, at medium on all three measures and hours plus targeted raw data, is hybrid. These ratings come from the Meeting SDK (Windows) skill in the partner-built Zoom plugin.